**IAM permissions for `S3SessionStore`**

`S3SessionStore`, the TypeScript Claude Agent SDK's reference `SessionStore` adapter that keeps session transcripts in S3, needs four IAM actions on its bucket or prefix:

- `s3:PutObject`
- `s3:GetObject`
- `s3:ListBucket`
- `s3:DeleteObject`

For retention, consider S3 lifecycle policies. The adapter is reference code that is not maintained for production, so granting these permissions is one of the items to work through before deploying it.